# How to sketch CMEK correctly for an architecture review

A whiteboard sketch of Anthropic's customer-managed encryption keys (CMEK) needs two regions, four items, and three arrows. These steps produce an accurate one.

1. **Mark two regions.** Label one as your cloud and the other as Anthropic.
2. **Fill in your cloud.** It contains your key, inside your key management service (KMS), and your cloud's audit log. Draw the key only once. It never leaves the KMS, and Anthropic keeps no copy.
3. **Fill in Anthropic's side.** It contains the data keys and your stored data.
4. **Connect your key to the data keys.** Label this arrow "wraps and unwraps". It spans the two regions, because data keys cross between Anthropic and your cloud.
5. **Connect the data keys to the stored data.** Label it "encrypt and decrypt". Steps 4 and 5 together show envelope encryption: data keys protect the data, and your key protects the data keys.
6. **Connect your key to the audit log.** Label it "calls can be logged". That log can record every operation Anthropic performs with the key. Where the logging has to be turned on, it is a setup prerequisite.

Before presenting, check for three errors. An arrow from your key straight to the stored data is wrong, since your key does not encrypt that data directly. An arrow carrying stored data into the KMS is wrong too, because your data never goes there. If the sketch includes the Compliance API Activity Feed, label it as showing changes to the CMEK configuration and send no key-operation arrow to it, as key operations do not appear in that feed.